**Loop, hook or deferred result: three needs around Claude tool calls**

A tool that takes a long time does not have to hold Claude up. Replying to the call immediately and delivering the result later, while Claude continues, is what async tools in the Messages API allow. A developer tired of hand-writing the cycle of running tools and sending back their results can pass it to an SDK helper, the tool runner. Code that should execute ahead of every outgoing request and after every received response in the Anthropic SDKs belongs in SDK middleware.